The data team at a penetration-test scheduling marketplace wants a funnel chart with three stages: invitation created, customer connected their Anthropic account, extra access live. The middle stage has no data behind it.

Claude Platform doesn't expose that stage. The connection happens in Anthropic's Verification Portal, where an end customer links their user profile (the record that identifies their traffic) to their own Anthropic organization. Anthropic sends the platform no notice of it, and no field on the user profile records it.

The person who can confirm the link is the end customer, who sees the linked user profile under **Linked accounts** in the portal. The last stage is measurable: retrieving the user profile and reading `programs` shows whether a program's `status` is `active`. That value reports whether a program applies, which is a different question from whether the link exists.